**Self-test: true or false on measuring on-demand compaction**

These statements concern on-demand compaction, the Claude Messages API beta (header `compact-2026-09-04`) in which a request carrying `"compaction": {"type": "summarize"}` returns a signed `compaction` block holding a summary instead of a reply. Decide on each one before reading the answer.

**1. A compaction response that shows zero `input_tokens` and zero `output_tokens` cost nothing.**
False. Those top-level fields are zero only because no reply was generated. The summarization call is billed, and it counts toward your rate limits, the same as any other request.

**2. The tokens spent on summarizing can be found in the response.**
True. `usage.iterations` lists the call as the `compaction` entry. A conversation's real consumption is the sum across `usage.iterations`; a total built from the top-level fields comes out too low.

**3. Each later request that includes the block pays the compaction cost again.**
False. Sending the block back adds no compaction cost.

**4. The `compaction` block can hold a prompt caching breakpoint.**
True. Setting `cache_control` on the block places the breakpoint after the summary.

**5. Passing `compaction` to the token counting endpoint changes what it counts.**
False. That endpoint ignores the parameter.

**6. So a token counting request can never fail because of `compaction`.**
False. There is one exception. If the request sets `compaction` and its `messages` include an async tool's `tool_result` block with `status: "running"`, it returns a 400 error.